Architecture intern Felix opens his firm's headset walkthrough app in a simulated room and finds himself staring at one wall. He wants to turn, step closer to a floating floor plan, and get back if he ends up lost.

The iOS Simulator pane in Claude Code Desktop (public beta, macOS; Claude Desktop v18.35363.0 or later for visionOS) offers three ways to navigate an Apple Vision Pro simulator.

To look around, Felix clicks an arrow on the **Look** pad beside the screen, right-drags or **Control**-drags on the screen, or presses **Option** with an arrow key. To move forward, back, or sideways, he clicks an arrow on the **Move** pad, scrolls on the screen, or presses **Option+Shift** with an arrow key. The keyboard shortcuts apply after he clicks the screen.

The **Reset view** arrow between the two pads restores the starting view.